# A pop-up window the agent needs to know about

On a wholesale flower supplier's site, order details open in a second tab. The developer of a florist's purchasing agent has been pasting a list of tabs into the prompt by hand.

The browser toolset in the Anthropic Python SDK (beta) has a required place for that information. A custom driver, the subclass of `BetaAbstractBrowserToolset20260801` that operates the browser for Claude's browser use tool, defines `_browser_state`. It returns a `BetaBrowserState` with one entry per tab plus `state_changes`. The driver's `__init__` forwards toolset options to the base class. Below, `backend` is the developer's own browser wrapper.

```python
def __init__(self, backend, **options):
    super().__init__(**options)
    self.backend = backend

def _browser_state(self, context: BetaToolsetCallContext) -> BetaBrowserState:
    return BetaBrowserState(
        tabs=[
            BetaBrowserStateTabEntryParam(
                tab_id=tab.id,
                title=tab.title,
                url=tab.url,
                active=tab.id == self.backend.active,
            )
            for tab in self.backend.tabs()
        ],
        state_changes=self.backend.drain_changes(),
    )
```